**Finding out which credentials an exchange needs**

To learn which credentials a selected exchange requires before connecting it to Tres Finance, Claude takes the exchange's lowercase `id` and passes it as `exchangeName` in a GraphQL query. The response lists the fields, each with a `name`, `type`, `description` and `mapping`. Step EX-2 of the tres-wallets-upload skill, in the TRES Finance plugin for Claude Code, prescribes this lookup, and the query it runs is `exchangeRequiredFields`:

```graphql
query ExchangeRequiredFields {
  exchangeRequiredFields {
    requiredFields(exchangeName: "<exchange_id_lowercase>") {
      name
      type
      description
      mapping
    }
  }
}
```